**Q: After my request reaches Google Cloud's Vertex AI, what does Claude do with the text before I get an answer?**

Claude processes it in four stages:

1. **Tokenization** splits the input into smaller chunks called tokens.
2. **Embedding** converts each token into a long list of numbers that represents all possible meanings of the word.
3. **Contextualization** adjusts each embedding based on its neighbors, highlighting the meaning that fits best.
4. **Generation** passes the adjusted embeddings through an output layer that produces probabilities for each possible next word, and Claude selects one.

These four stages make up the Model Processing step of a request, which sits between your server's request to Vertex AI and the response Vertex AI sends back.